At the end of each deployment, the pipeline at a hiking-trail app company verifies its own identity configuration. A developer wants one more step that marks the matching Claude security item as done, and spends an afternoon hunting for a write call to use with the company's Compliance Access Key.

The Compliance API has no way to do this. It reads Security posture attestations, which are people's recorded statements about a control, and cannot make them. An attestation has to come from a person who is allowed to attest, working on the Security posture page in claude.ai Organization settings. The pipeline can still help by notifying that person when its verification finishes. Afterward, it can watch the Activity Feed, which records an activity when someone attests, using the `read:compliance_activities` or `read:org_audit` scope.